**Q: This is my first Claude Code plugin agent, and I've drafted its system prompt as "I will analyze the pull request..." since the agent is the one doing the work. That's the recommended voice, isn't it?**

It isn't. The system prompt design guide in the plugin-dev plugin's agent-development skill (`system-prompt-design.md`) says to use the second person, addressing the agent directly. It rejects the first person you drafted, and the third person as well:

```
✅ You are responsible for...
✅ You will analyze...
✅ Your process should...

❌ The agent is responsible for...
❌ This agent will analyze...
❌ I will analyze...
```

Your opening line would become "You will analyze the pull request...", and the rest of the prompt should speak to the agent as "you" in the same way.